**`sshHostProgramsPreinstalled` in Claude Desktop (Beta)**

`sshHostProgramsPreinstalled` is a boolean managed configuration key, marked Beta, that makes Claude Desktop use preinstalled programs on SSH hosts. It joined the configuration reference in v18.19841.1 (2026-12-01), although some earlier versions already read it. Its JSON shape is:

```json
{
  "codeSurface": {
    "sshHostProgramsPreinstalled": "<boolean>"
  }
}
```

Only device management can supply the key. Claude Desktop ignores a value that comes from a local configuration file, a bootstrap server or the Admin Console. Each host must be filled for each release before devices update to that release, or they cannot connect to the host. In Windows machine policy, the key hides all per-user policy.